A customer writes that they have already removed your app on their Linked platforms page and want their second Claude organization to pay from now on. No unlink is needed from you; send them straight to approve again. Afterward, save the new `connection_id` over the old value, along with fresh OAuth tokens if your app uses them. The profile returns to **Linked**, and the first organization's spend cap for your app stays behind. These rules govern organization moves in Linked billing, a Claude Platform OAuth beta feature.